Token-based recovery of a Claude stream is opt-in. A Messages API request has to enable it, and even then the special steps address just two situations. One is a stream stopped by a limit, either `max_tokens` or the server timeout, where the client looks for a resumption token in `message_delta` (the timeout can also end in a `timeout_error`). The other is a failure on a request that already carried a resumption token, where the client resends with that token. The beta feature behind both is Resumable Messages.